**The stop reason shows up twice in one response**

A developer inspecting a Claude Messages API response notices that `max_tokens` appears both in `stop_reason` and as the `type` of a neighboring object. That duplication is expected when the request enables Resumable Messages (beta), because every response to such a request fills in the object and mirrors the stop reason there. Without the beta, the same field would be `null` on that response and would hold a value only for a `refusal`. The field is `stop_details`.